Selecting Claude Opus 5.5 on Amazon Bedrock from PHP means writing the model ID in Bedrock's form. IDs on that platform begin with a prefix, `anthropic.`, followed by the model name. A request through the Anthropic PHP SDK's Bedrock client, `MantleClient`, shows the prefixed ID in place:

```php
use Anthropic\Bedrock\MantleClient;

$client = new MantleClient(awsRegion: 'us-east-1');
$message = $client->messages->create(
    model: 'anthropic.claude-opus-5-5',
    maxTokens: 16000,
    messages: [
        ['role' => 'user', 'content' => 'What is the capital of France?'],
    ],
);
```